**Why does breakdown-to-next-report list how old each data source is? Seems like clutter in a breakdown diagnosis.**

The age is there because stale data leaves no visible trace in the result. This Claude for Manufacturing skill tells Claude to check the freshness of anything that comes from an export and to name the age of each source in the output. According to the skill, a scheduled export that silently stopped is the normal failure in this chain. A diagnosis built on an old sensor window or old maintenance history reads exactly like one built on current data, so without the stated ages a technician could not tell the difference from the text.